**Q: Given a Sessions API span in my trace, how can I tell which thread or resource the call touched? Also, do the SDK's spans have attributes of their own?**

An `anthropic.sessions.<method>` OpenTelemetry span carries the session attributes plus two `string` IDs. `anthropic.session.thread.id` identifies the session thread that the method acts on. `anthropic.session.resource.id` identifies the session resource that it acts on, and for `anthropic.sessions.resources.add` it is the ID of the new resource.

As for the second part, the Anthropic SDK's version of the span also has the attributes shared by every SDK span for a request. The same is true of the SDK's `anthropic.messages.batches.<method>` spans for Message Batches API requests.